**Each side waiting for the other**

The server is keeping a tool call back until earlier calls have answers, and the client is keeping its answers back until more calls appear. Neither moves. A Claude Managed Agents client can get into this position when its session has async tools enabled, since the server may release a call only after others are answered. The remedy lies with the client: act on the calls already received, sending a `user.custom_tool_result` or `user.tool_confirmation` for each as soon as it is ready, and drop any logic that batches answers.